When adding features makes an agent's performance vary, the developer should assemble a test set that is representative and grounded in how customers use the agent. Anthropic gives this advice in its September 2025 guidance on testing and improving agents built with the Claude Agent SDK. The test set is intended for programmatic evaluations, which Anthropic also calls evals.